An engineer at a drone-photography studio has written a Go function called `getForecast` and created her server object, but nothing in `main()` ties the two together. The function just sits in the file.

In the Model Context Protocol (MCP) Go SDK, `github.com/modelcontextprotocol/go-sdk/mcp`, that link is made with `mcp.AddTool`. A tool is a function the LLM can call with user approval, and registering one takes three arguments: the server made by `mcp.NewServer`, an `mcp.Tool` holding the name and description, and the handler function that executes the logic.

```go
mcp.AddTool(server, &mcp.Tool{
	Name:        "get_forecast",
	Description: "Get weather forecast for a location",
}, getForecast)
```

The tool's name, `get_forecast`, is a string she supplies, separate from the Go identifier `getForecast`. The MCP weather tutorial makes a second call of the same form for `get_alerts`, described as "Get weather alerts for a US state", before running the server.